A card shown by a commerce agent should display only records the server filled in, so presentation tools receive IDs and the server supplies the product, order, or change details. Likewise, handing analysis to a helper must not widen what the main agent can modify: the merchant analysis subagent may read data, yet the set of writable IDs stays untouched by it. Both cases are extensions of the server-issued-ID rule in Anthropic's commerce agents guide by Ali Shazal and Matthew Koen, dated September 2, 2026.